**Q: Claude Code asks me to sign in over and over, and sometimes the login just fails. How do I reset it?**

Force a clean logout and login. According to the troubleshooting guide in the anthropics/claude-code-monitoring-guide repository, the sequence for repeated authentication prompts or login failures is to run `claude /logout`, close the terminal, open a new terminal and start `claude`:

```bash
claude /logout
# Close terminal
# Open new terminal
claude
```

Should the problem persist after that, the guide's second step is to clear the auth data by removing the `auth.json` file and then to run Claude Code again:

```bash
rm -rf ~/.config/claude-code/auth.json
claude
```